**Claude Code Q&A: additional working directories**

*My project spans two folders. Can Claude Code work in more than one directory, and can I keep its bash commands from drifting to another one?*

Version 1.0.18 addressed both. It added the `--add-dir` CLI argument for specifying additional working directories. It also added the environment variable `CLAUDE_BASH_MAINTAIN_PROJECT_WORKING_DIR`, which freezes the working directory for bash commands. A third change in that release was support for streaming input without requiring the `-p` flag. Later, version 1.0.42 improved the `/add-dir` slash command by adding tilde (`~`) expansion, so paths given to that command could use `~`.